QuickDesign's example of a correct setting-locked prompt, one that keeps the avatar photo's surroundings, edits `@Image1` (the avatar) to add a product shown in `@Image2`:

```
Edit @Image1 to add a beige low-top sneaker matching @Image2 EXACTLY,
held with both hands at chest level. Keep the room, lighting, outfit,
hair, makeup, jewelry, and pose framing unchanged from @Image1.
```

The skill, in anthropics/claude-plugins-community, advises trusting the reference and describing only what is new, because verbose, scene-prescriptive prompts inadvertently trigger compose mode, in which a fresh image is rendered.